**Our definitions and targets contradict each other across documents. Which Business Context Skills - Automations.app skill finds the conflicts?**

Use `business-context-conflict-freshness`. The Claude marketplace listing for the Business Context Skills - Automations.app plugin describes it as an audit of three kinds of material: business definitions, targets and notes.

The audit looks for conflicts along four lines, which are scope, approval, version and effective dates. Two notes that give different effective dates for the same target, for example, would be the kind of conflict it is meant to examine. Beyond the audit itself, the skill drafts a resolution plan. The listing's verb for that step is "draft," so what you get is a proposed plan for settling the conflicts.